**I'm new to Claude plugins. What actions does the Control Chrome extension actually give Claude?**

Control Chrome, an extension in the Claude plugin marketplace for controlling Google Chrome, gives Claude ten tools, each a named action that Claude can call:

- open_url
- get_current_tab
- list_tabs
- close_tab
- switch_to_tab
- reload_tab
- go_back
- go_forward
- execute_javascript
- get_page_content

Going by their names, five of them work with tabs (get_current_tab, list_tabs, close_tab, switch_to_tab and reload_tab), and three handle navigation (open_url, go_back and go_forward). The remaining two are get_page_content, for reading a page, and execute_javascript, for running JavaScript. The extension controls the browser programmatically through Chrome's AppleScript API.